Before letting the marketing team install anything, Hana, who manages tools at a small travel agency, likes to see what a plugin contains and which outside address it talks to. The team has asked for help redoing the agency's homepage with Claude.

The marketplace page for Website Redesign & Landing Page Design lists two items under "What's included." The first is Pagespool for Website Screenshots, which connects to api.pagespool.com. The second is website-redesign, which handles website redesign and landing page design. Hana can note both for the team: one component with a named external connection, api.pagespool.com, and one component for the design work itself. Those two are the full contents shown in the listing.